**Pull request: adapt the in-sandbox SDK worker sample for our self-hosted Claude Managed Agents server**

**Why.** Our worker, the process that runs a session's tools, began as Anthropic's sample for running the SDK worker inside the sandbox. That sample reads the environment key, so it doesn't work as written for a production container on a self-hosted server.

**Background for reviewers.** The server treats two credentials differently. `ANTHROPIC_ENVIRONMENT_KEY` is accepted for all of an environment's sessions. The work item's secret is accepted for exactly one. Each of our containers handles one session, so it should hold the secret and never see the key.

**Changes.**

1. The launcher stops passing `ANTHROPIC_ENVIRONMENT_KEY` to session containers, and the worker code stops reading it.
2. The launcher writes the work item's secret to the container's standard input.
3. The container's entrypoint saves that input to a file before launching the worker. Permissions limit the file to the container's user, and `ANTHROPIC_WORK_SECRET_FILE` is set to its path.
4. The SDK dependency moves to the latest version.

**About the version bump.** Please don't split item 4 into a later change. On an earlier SDK version, the worker executes every tool call as soon as it arrives, including calls that need approval and calls that a policy denies. On the latest version, the worker waits for approval where a call needs it and never runs a denied call.

**What to verify.** List the variables in a running session container and confirm that the environment key is absent. Check the secret file's owner and mode. Then trigger a tool call that requires approval and confirm that nothing runs until the approval is given.